# Self-check: agent loops after a move to adaptive thinking

These exercises concern a tool-using agent on the Claude Messages API with Claude Sonnet 4.6. It is moving from extended thinking (`"enabled"` plus `budget_tokens`, deprecated on this model) to adaptive thinking (`"adaptive"` plus `output_config.effort`). Decide whether each statement is true before reading the answer.

**1. The agent must keep sending `interleaved-thinking-2025-05-14` to think between tool calls.**
False. Thinking between tool calls, called interleaved thinking, is always possible in adaptive mode and needs no beta. The beta requirement belonged to extended thinking, where interleaving was also limited to particular models. Remove the value from the betas.

**2. The final assistant turn may now begin with a block other than thinking.**
True. Extended thinking requires that turn to open with a thinking block. Adaptive thinking lets it open with any block.

**3. Forced tool use works on every model once thinking is adaptive.**
False. With extended thinking, forcing tool use returns an error. With adaptive thinking the outcome depends on the model, so support has to be confirmed for the one being called.

**4. This Python line is a safe way to get the answer.**

```python
print(response.content[1].text)
```

False. The index presumes that a thinking block sits first. That assumption came from extended thinking, where Claude thinks at the start of each assistant turn. In adaptive mode Claude Sonnet 4.6 thinks only when the request calls for it, and some responses have no thinking block. Selecting by type handles both cases:

```python
for block in response.content:
    if block.type == "text":
        print(block.text)
```